# When the MCP tunnel proxy can't reach your MCP server

In a Claude Enterprise MCP tunnel, the proxy forwards each request along a route, which maps a name to an MCP server's internal URL. Three messages in the proxy's log concern the server's host and address.

**`upstream connection failed` or `DNS lookup failed`.** Investigate from inside the proxy's pod or container. Four things deserve a check: the host and port on the route, DNS, any firewall, and any network policy.

Helm installs have one more candidate. If the chart's egress policy is turned on, the server also has to appear in `networkPolicy.egress.mcpServers`, a top-level value. Look at the list before you edit it. A default rule allows every pod in the release's namespace, and that rule ends as soon as the list has one entry. If the list is empty today, enter your other MCP servers along with the one that you are fixing.

**`IP validation failed`.** Find out which address the MCP server's hostname resolves to. Run the lookup on the proxy's host, or from a pod in the cluster if you deployed with Helm:

```bash
dig +short docs-mcp.example.corp
```

Replace the example hostname with your server's. Leave IP validation enabled whatever the result is. Allowing another address range is the remedy in one case only, which is when the resolved address is legitimate.

After you edit a setting, apply the change. On Helm, a new pod writes its startup errors to the log of its `check` container.